**I want to archive whatever Claude fetched, both articles and PDFs. What's in the result that I can store?**

A successful result from the web fetch tool has three fields to keep. `url` is the address that was fetched, `content` is a document block holding the fetched material, and `retrieved_at` is the timestamp of retrieval. The document's `source` tells you how to read the data. A text page has `"type": "text"` with readable text in `data`. A PDF arrives base64-encoded:

```json
{
  "type": "web_fetch_result",
  "url": "https://example.com/paper.pdf",
  "content": {
    "type": "document",
    "source": {
      "type": "base64",
      "media_type": "application/pdf",
      "data": "JVBERi0xLjQKJcOkw7zDtsOfCjIgMCBvYmo..."
    },
    "citations": { "enabled": true }
  },
  "retrieved_at": "2025-08-25T10:30:02Z"
}
```

In a Claude API response, this object is the `content` of a `web_fetch_tool_result` block.